Lena's Model Context Protocol (MCP) server drives a multi-stage deployment process. She keeps pasting more guidance into the introductory text that the server sends to clients, and it has grown to hundreds of lines with more still to add.

That channel is the wrong size for the job. As the MCP Skills Extension proposal (SEP-2640, created 2026-04-23) explains, server instructions travel in the `instructions` field of the `server/discover` result, and their size is bounded in practice. The proposal cites the 875-line mcpGraph skill as a complex workflow that does not fit there, and this limit is one of its reasons for serving skills over MCP. Lena can move the deployment guidance into a skill, a directory with a `SKILL.md` and any supporting files, and expose each file as an MCP resource, conventionally under `skill://`.